Jeff Rubin had taught at Syracuse University for 30 years when Anthropic interviewed him for a Claude Enterprise customer Q&A. By his account, he started working with the chancellor on a digital transformation strategy about five years before that conversation, and two years before it he was appointed the university's inaugural Chief Digital Officer. The role covers enterprise security, applications, academic computing, research computing and, as its newest area, data and AI.